The EFS platform setup steps on Amazon Bedrock, followed by a company that wants to offer Enterprise Frontier Safeguards to the customers it serves Claude to, change account-level settings. They switch off EFS and Enterprise Data Controls for the whole AWS account, and the account could lose its zero data retention as well. Two kinds of account should therefore be avoided: one that has EFS for the company's own traffic, and one that has zero data retention.